Trail descriptions reach a hiking app's assistant at two moments. When a walker opens a trail page, the app already holds the text. When the walker asks for "something shorter nearby", a lookup has to run in the middle of the conversation. The developer is deciding between the Messages API and Managed Agents.

Both moments call for search results: `search_result` content blocks that pass the app's own text with a `source` and `title`. The Messages API accepts them by two routes. Pre-fetched descriptions go directly in a user message, beside the `text` question, and looked-up descriptions go in a tool result.

Managed Agents supports only the tool result route, such as a `user.custom_tool_result` event, and doesn't accept the blocks in `user.message` events. It also needs `citations` on every block, with `enabled` set to `true`, and its `agent.message` events include no citations. The Messages API covers both moments as designed.